Facing a certificate error on a test machine, Lucía, a DevOps engineer at a travel startup, reaches for an old shortcut and tells git to stop checking certificates. She tries it for all servers, then only for the company's git host. The plugin repository fails to load both times.

Claude Desktop on 3P doesn't honor that shortcut. Setting `http.sslVerify` to `false`, whether for every address or for the marketplace's address, doesn't turn off certificate verification when Claude Desktop clones a git plugin marketplace, the repository that holds the `marketplace.json` catalog.

Lucía needs to fix the actual cause, which the banner on the **Plugins** page states. For `CRYPT_E_NO_REVOCATION_CHECK (0x80092012)` on Windows, the proxy's certificates or git's system-level `schannel` settings need changing. For a certificate authority that Claude Desktop distrusts, the host can get a certificate from another authority. She then clicks **Retry** in the banner.